Safe tool calls can run, high-risk ones can be refused, and unclear ones can be put on pause, with the Claude Managed Agents server sorting them. A pause occurs when the server is unable to judge the call. The permission policy behind this behavior is `auto`, and it is the recommended value for the `default_config` of the prebuilt `agent_toolset_20260401` toolset:

```yaml
default_config:
  permission_policy: {type: auto}
```